Eve Legal's platform for plaintiff law firms puts Claude to work as soon as a new document lands. According to Anthropic's case study, Claude classifies the document, triggers the right workflow, extracts its contents, and builds it into the case chronology and downstream drafts. Lawyers work with all of this conversationally, chatting with their cases directly inside Eve. About a year before the case study, Eve moved the whole system from a retrieval-augmented generation (RAG) architecture to an agentic one.